The Connectors API, the part of the Claude API that includes endpoints such as List Connector Request Blocks, is in beta. Only Claude Enterprise organizations can use it. Two kinds of organization are explicitly excluded: Claude Platform (Claude Console) organizations, and organizations that have HIPAA readiness enabled.